# What happens when earlier content changes under a thinking block

Suppose your code edits something that sits ahead of a thinking block Claude already produced, or omits or relocates one thinking block from among several. On a model with preserved thinking, for example `claude-haiku-5-5` or `claude-fable-5-2`, the affected block no longer passes the Claude API's prefix check, the test of whether the content preceding a block is unchanged. The 400 error that reports this reads ``Invalid `signature` in `thinking` block. The block is bound to a different conversation``. A path such as `messages.1.content.0` comes first and identifies the block, and a description of the change can follow.